**TypeScript and Python under `/new-sdk-app`: a comparison**

The `/new-sdk-app` command in Anthropic's agent-sdk-dev plugin scaffolds a Claude Agent SDK application in either of two languages. The plan has the same stages for both, but the packages, files and checks differ.

| Stage | TypeScript | Python |
|---|---|---|
| Package | `@anthropic-ai/claude-agent-sdk` on npm | `claude-agent-sdk` on PyPI |
| Initialization | `npm init -y` | a `requirements.txt`, or `poetry init` |
| Configuration | `package.json` and `tsconfig.json` | config files only if needed |
| Install | `npm install @anthropic-ai/claude-agent-sdk@latest` | `pip install claude-agent-sdk` |
| Version check | package.json, or `npm list @anthropic-ai/claude-agent-sdk` | `pip show claude-agent-sdk` |
| Starter file | `index.ts` or `src/index.ts` | `main.py` |
| Final check | `npx tsc --noEmit` | imports and basic syntax |

TypeScript carries more required configuration. Its `package.json` gets type "module" and a set of scripts that includes a "typecheck" script, and its `tsconfig.json` is written with settings suited to the SDK. On the Python side, extra configuration files are optional.

The install commands reach the newest release in different ways. The npm command asks for it with the `@latest` tag, whereas pip installs the latest version by default and needs no tag.

Both starter files hold a basic query example with proper imports and basic error handling.

Verification has different depth in each language. For TypeScript, Claude is instructed to fix all type errors and to proceed only when type checking passes with none left. For Python, it verifies that imports are correct and looks for basic syntax errors. In both cases the command says the setup is not complete until the code verifies successfully.